A platform engineer named Tomasz collects telemetry from the Claude Code installations across his company. He wants to count how often an action that Claude attempted was blocked or held for approval, so he can see where the team's rules interrupt work.

Version 2.1.307 of Claude Code added an OpenTelemetry event that covers this, named `claude_code.safety_event`. Claude Code emits it for each tool call that was stopped, prompted or sent back by one of five mechanisms:

- a permission rule
- auto mode
- a safety check
- a hook
- the sandbox

Because the event fires once per affected tool call, Tomasz can look for `claude_code.safety_event` in his telemetry and count those interventions. It covers calls that raised a prompt or were sent back as well as calls that were stopped outright.